**Q: My company is on a Team plan. How do I ask Claude something while I'm taking a course in Claude Academy? Is there a shortcut?**

First, an owner of your organization has to turn on the Claude in Academy setting, which applies to Team and Enterprise plans. Once it's on, sign in to Claude Academy with your account in that organization, then:

1. Click "Ask Claude," or use the keyboard shortcut: ⌘K on Mac or Ctrl+K on Windows.
2. Type your question.
3. Press Enter.

When Claude responds, it may take into account the page you're currently on and your course progress.